Every morning at five, an unattended process at a ski resort asks Claude to turn overnight snow readings into a trail report. No person starts it, and the seasonal engineers who maintain it come and go. The team wants a credential that belongs to the job rather than to any one of them.

The Claude Console introduced service account keys on August 27, 2026. A service account key is an API key that acts as a service account and carries that account's permissions. The team creates the key in the Claude Console for the service account behind the trail report and gives it to the morning process.

Its lifetime follows the account. Once the service account is archived, the key stops working, so the team should archive that account only when the trail report is being retired.